An Agent Skill should be tested with all the models that it is planned for. A Skill is an addition to a model, which makes its effectiveness dependent on the model underneath. Instructions that work perfectly for Claude Opus might need more detail for Claude Haiku. When one Skill will be used across multiple models, the goal is a set of instructions that works well with each of them.